`managedProjects` is a managed-configuration key in Claude Desktop on 3P, shown as "Managed projects" and available since version 20.10192.0. Its value is an array of objects, each defining a ready-made project. Every user gets their own copy, and Claude gets a project's instructions in each task in it. Users can change, archive, or delete their copy. Later edits by the administrator reach only the copies that users haven't changed, and removing a project from the key leaves users with their copy.